The head of a five-person marketing team notices that his colleagues keep pulling the same performance numbers again whenever someone asks how a channel is doing. He wants one place that everyone can open to get current figures and look closer at a single channel.

A live reporting dashboard is the answer shown in "How Anthropic's marketing team uses Claude Cowork," an on-demand Anthropic webinar. The dashboard is something a team opens instead of re-pulling numbers, and it has drill-downs by channel. It is one of three Claude Cowork workflows that Austin Lau, who works in growth marketing at Anthropic, runs weekly and demos in the webinar. The other two are a morning briefing and a Google Ads search term audit.